**A CMEK key's timeline on Claude Platform: before, during, and when it can't be used**

Coverage by customer-managed encryption keys (CMEK) is easier to reason about in time order, because different rules matter at each stage.

**Stage 1: before setup.** Two checks come first. The workspace must be eligible: a key can be attached only if the workspace has **Standard data retention** (30 days) or uses Enterprise Frontier Safeguards (beta). An organization that relies on zero data retention (ZDR) should compare each workspace against those two conditions. The team should also review together which features CMEK turns off or changes, knowing that Anthropic's list is not exhaustive. A beta or research preview feature that isn't named in the Claude Platform coverage lists might not be covered.

**Stage 2: the key takes effect.** This moment divides the data. Anything written earlier is existing data, encrypted with Anthropic's key.

**Stage 3: normal operation.** Covered data, such as message content, is now encrypted with the customer's key. Time still decides some cases. Data with a time to live (TTL) shorter than 24 hours is under Anthropic's key, with cache as an example, and so is data that isn't at rest. The threshold is a TTL of 24 hours, a separate figure from the 30 days of Standard data retention.

**Stage 4: the key can't be used.** Three kinds of record are kept under Anthropic's key with this stage in mind: the Activity Feed, audit logs, and telemetry network traffic such as OpenTelemetry. The arrangement lets the customer maintain compliance even when its own key is unusable.